The manager of a small touring band has to put five musicians in a hotel after a show. He would like to do the looking and comparing with Claude, but he wonders where he would sign in, where he would pay, and where he would see the final figure for a privately priced room.

Brek's listing in the Claude marketplace answers this for the Brek - Hotel Wholesale Booking plugin. According to the listing, the plugin lets users search hotels, compare public and private wholesale rates, and book on Brek with transparent markups. Four things happen on Brek's own site: the listing says that "Exact private prices, sign-in, payment, and booking are completed securely on brek.com." The manager can therefore search and compare through the plugin, then go to brek.com to see the exact private price, sign in, pay and complete the booking.